**Q: I help maintain an MCP SDK. What were maintainers asked to build for the tiering conformance checks?**

SEP-1730, the Model Context Protocol (MCP) SDK tiering proposal created on 2025-10-29, asked SDK maintainers to implement an "everything server" from a spec, which is the example server that a Conformance Test Client runs against. The spec was sketched with four tools:

- `say_hello` returns simple text.
- `show_image` returns an image.
- `tool_with_logging` returns structured output and logs three events: start, process, end.
- `tool_with_notifications` returns structured output and has two notifications.

The sketch left the structured output format and the two notifications as unfilled placeholders. With a well defined spec and SDK documentation, the proposal expected the server to be easy to implement with any coding agent. SEP-1730 is Final and preserved as a historical record.